**Other uses of a Skill's `name` slug**

The `name` value in a Claude API `SkillVersion` object, returned by Create Skill Version (`POST /v1/skills/{skill_id}/versions`), is the Skill's immutable kebab-case slug, and it appears in two more places. It serves as the top-level directory of the Skill's mounted files. It is also the base name of an archive downloaded for the Skill.